**Could someone give me concrete cases of controls needing no action in the Compliance API's Security posture daily check? I want test fixtures.**

Here are two from a first run. For `directory_sync_enabled`, the SIEM holds an `attested` activity with `accepted_risk`, created at `2026-10-20T15:04:00.220114Z`. The endpoint returns `status` `failed_check_accepted_risk`, `state` `in_force`, and the same time in `attested_at`. The times are equal and that status pairs with `accepted_risk`, so this is row 1 of the decision table: Match.

For `allowed_invite_domains`, nothing is stored, and the response has `status` `descriptive` with `attestation` `null`. This control is set aside before comparison under rule S4, which skips entries whose `status` is `descriptive`, `not_applicable`, or `not_evaluated`.